The SECURITY.md file of the GitHub repository anthropics/claude-code-playground sets out Anthropic's stated position on security before explaining how to report a problem. It says: "The security of our systems and user data is Anthropic's top priority." The policy adds that Anthropic appreciates the work of security researchers who act in good faith in identifying and reporting potential vulnerabilities.